**Q: Does Claude's monthly recap give tips for using Claude better? My sister's shows two suggestions and mine has only one, so is something broken?**

Nothing is broken. The tips are in the "Expanding your skills" part of the recap, which can hold two lists. "Where you're working well with Claude" has short notes, each with a check mark, on habits that are working for you. The second list is titled "2 things to try" or "One thing to try" and shows one or two cards. Each card has a suggestion drawn from your activity and a button to act on it, such as "Copy a prompt" or "Connect this tool." Either list can be absent altogether. The recap requires memory to be on and a Free, Pro, Max, or Ultra plan.